Someone who has a static chart, a piece of text, a shape, or an image and wants it to move can have Claude animate it on a Team or Enterprise plan. The Claude changelog categorizes this ability under Artifacts, a feature of Claude, and gives it the name Claude Motion. The starting material for the animation is the user's own content.